The head of people at a construction company wants reviews to tell him when he can act alone and when the general counsel must sign off.

The escalation question in the cold-start-interview skill of Anthropic's employment-legal plugin (claude-for-legal repository) captures this. It asks who receives matters needing someone more senior: a termination with discrimination or retaliation risk, an investigation that escalates, a classification call at the edge, an accommodation denial, or a decision above his authority. He answers with a name, a role such as the GC, or "I decide myself."

The plugin uses the answer to choose between "you can handle this" and "loop in [X]." It feeds escalation routing in `/termination-review`, `/worker-classification`, `/investigation-open` and every other skill. Claude records it in the plugin config under `## Practice setting` or in `## Who we are`, at:

```
~/.claude/plugins/config/claude-for-legal/employment-legal/CLAUDE.md
```